Rejected, not merely billed more: that is the possible outcome when a Claude API request alters its system prompt or `tools` on certain models. Such a request can fail with a 400 error, and waiting for a natural break, like the first request following a compaction, offers no guarantee. Moving the new instructions or the added tool into `messages`, where the platform supports that, is the advised alternative (adding a tool in a message is in beta). The models affected are those that run the prefix check.